"User access" in the Claude SAML app's settings in the Google Admin console controls who can reach Claude through Google Workspace single sign-on (SSO). The admin enables the app for the relevant Organizational Units (OUs) or groups and clicks "Save." Verification follows. If SCIM provisioning is enabled, the provisioned people should appear in the Claude organization's member list. A test user should also log in via SSO and land in the organization's workspace.